**Since AWS bills us for Claude Platform on AWS, I assume monthly caps and rate limit increases are handled in AWS too. Right?**

Only the invoicing is handled there, through AWS Marketplace. Both of the controls you mention are in the Claude Console at `platform.claude.com`, and both need the Admin role.

On the **Spend limits** page, an Admin can set monthly limits for the organization and for its workspaces. On the **Rate limits** page, an Admin can click **Request higher limits** to ask for more. Anthropic manages rate limits directly, not through AWS quota systems. To see where the money went, open the **Cost** page, which breaks costs down by model and workspace.